**/org-planning vs /people-report in Cowork's HR plugin: which does what?**

Both are skills in the Human Resources plugin for Claude Cowork, and they serve different jobs. `/org-planning` handles headcount planning, org design, and team structure optimization. `/people-report` generates reports on headcount, attrition, diversity, or org health.

Headcount appears in both descriptions, so choose by the task. Planning headcount or rethinking how teams are arranged calls for `/org-planning`. Producing a report on headcount or attrition calls for `/people-report`. The engagement survey workflow in Claude Cowork uses `/org-planning` as its starting skill.